SEP-2106 is a Standards Track proposal for the Model Context Protocol (MCP), created on 2026-01-06 and now at Final status. One of its changes widens the TypeScript type of `structuredContent`, the tool result field that carries structured JSON output. The earlier definition permitted only an object with string keys:

```typescript
structuredContent?: { [key: string]: unknown };
```

The proposal replaces it with:

```typescript
structuredContent?: unknown;
```

The field remains optional in both forms. As a Final SEP, the text is a historical record, and the current MCP specification holds the authoritative requirements.